Both sets of action names, old and new, belong in a custom authorization service (policy engine) while a rollback from self-hosted Claude Managed Agents 0.20.0 is still possible. The old release goes on using the old ones, and 0.20.0 renames or splits some actions, so rules and grants need the new ones ahead of the server upgrade. To look the names up, open the documentation shipped in the new archive and search for `authorizer@v1`.